**I was told prompt caching captures basically all the input savings, so trimming is redundant. True on Claude Sonnet 5?**

Not in Anthropic's triage measurement. Input trimming, meaning image resizing plus tool search, cut costs further with caching already on. The 20-issue job cost $0.57 USD a run with caching alone, and trimming took 26% off. The long variant cost $1.38 USD, and trimming took 21% off. Compared with the 20-issue job with caching off, at $3.36 USD, caching and trimming together saved 88%. Each cost is a three-run mean from the responses' usage fields at Claude Sonnet 5's list prices, with cache writes at $2.50 USD and cache reads at $0.20 USD per million tokens. Cache read prices differ by model, so that $0.20 figure should not be carried over to another model.